**Refactoring notes: tidying a C# admin tool built on the Anthropic SDK**

Our admin tool uses the Anthropic C# SDK to send messages to the Claude API and to display message batches. This refactor removed one pattern and kept another.

*Removed: repeated `Validate` calls.* The API can, rarely, return a response that doesn't match the expected type. The SDK's default is to let such a response through and raise `AnthropicInvalidDataException` only when code directly accesses the property concerned. To check early, every call site looked like this, with `parameters` as a `MessageCreateParams`:

```csharp
var message = await client.Messages.Create(parameters);
message.Validate();
```

One client option now requests the same upfront check that responses are completely well-typed:

```csharp
AnthropicClient client = new() { ResponseValidation = true };
```

Had only one call needed the check, `WithOptions` would have been the narrower choice:

```csharp
var message = await client
    .WithOptions(options => options with { ResponseValidation = true })
    .Messages.Create(parameters);
```

`MaxRetries`, `Timeout` and `StreamIdleTimeout` offer the same two placements, on the `AnthropicClient` or through `WithOptions`.

*Kept: the page-by-page loop.* Paginated methods like `client.Messages.Batches.List` can be read item by item over all pages with `Paginate`, or a page at a time with `Items`, `HasNext` and `Next`. The tool prints a divider after each page, so it needs to see page boundaries:

```csharp
var page = await client.Messages.Batches.List();
while (true)
{
    foreach (var item in page.Items)
    {
        Console.WriteLine(item);
    }
    Console.WriteLine("---");
    if (!page.HasNext())
    {
        break;
    }
    page = await page.Next();
}
```

Only `List()` and `Next()` are awaited in this loop; `HasNext()` is a plain call.